Museums buy an audio-guide script writer that calls Claude through the EU multi-region endpoint, and its vendor must describe the bucket for their retained prompts and responses in Terraform.

For Enterprise Frontier Safeguards (EFS), in beta (Preview) on Claude models on Google Cloud (Google managed), the vendor saves a `main.tf` next to the `module` folder, which holds the Terraform module that Anthropic sends after approval:

```hcl
module "anthropic_cms" {
  source           = "./module/cms-setup"
  project_id       = "BUCKET_PROJECT_ID"
  anthropic_org_id = "YOUR_ANTHROPIC_ORGANIZATION_ID"
  contents         = "records_transcripts_cases"

  buckets = {
    eu = {
      name           = "YOUR_BUCKET_EU"
      location       = "europe-west4"
      endpoint_group = "eu"
    }
  }
}

output "anthropic_enrollment" { value = module.anthropic_cms.enrollment }
```

The `buckets` map takes one entry per region (a group of endpoints). A US entry would use `us-west3` with `endpoint_group = "us"`. The organization ID is in the Claude Console's organization settings. Keep the `contents` line to be able to review possible misuse, and choose the globally unique bucket name carefully, because name and location are permanent.